A software vendor has two kinds of clients. Some use its help-desk app, which happens to run on Claude. Others buy raw Claude API access through the vendor's gateway and build their own tools. The developer registering them with Anthropic needs to mark which is which.

The `access_type` field on a user profile, the record that attributes requests to an end customer, makes the distinction. For a customer that buys API access from you, set `access_type: "passthrough"`. For a customer that uses your product, leave it out, and the default `application` applies. In the Python SDK:

```python
# buys API access
gateway_client = client.user_profiles.create(
    name="Example Corp",
    access_type="passthrough",
)

# uses the help-desk app
app_client = client.user_profiles.create(name="Sample Ltd")
```

Both calls go to `POST /v1/user_profiles` and return a `uprof_` ID.